**Q: We upgraded the Go SDK but our code still passes `user-profiles-2026-09-04` on user profile calls. Harmless leftover, right?**

A: It is not harmless. As of version 2.19.0 of the Anthropic Go SDK (anthropic-sdk-go, 2026-12-07), passing the beta value `user-profiles-2026-09-04` or `user-profiles-2026-08-18` to the user profiles resource returned that older format, and the SDK's types did not describe it. You would get responses in one shape while your Go types expected another. In that release the beta user profiles resource stopped sending a beta value by default and matched the generally available fields, plus `policy_attestations`. Remove the old value so that the responses fit the types.